Getting cross-tool search over email, chat, documents and wikis starts with adding Anthropic's plugin marketplace and then installing one plugin from it. The marketplace step, `claude plugin marketplace add`, comes first and points at the knowledge-work-plugins repository. After it comes `claude plugin install`:

```bash
claude plugin marketplace add anthropics/knowledge-work-plugins
claude plugin install enterprise-search@knowledge-work-plugins
```

What this sequence sets up is the Enterprise Search plugin.